**Our nightly job tags claude.ai projects from a saved ID list. A team upgraded its project last month, and its recent work isn't showing under the tag we added since. Why?**

Your list almost certainly still holds the classic project's ID. Upgrading archives the classic project and creates a new project, with a different ID, in the new projects experience, and new work runs in that upgraded project. The project tag endpoints (in beta under `ce-project-tags-2026-10-09`) accept both IDs, so the job appears to succeed, but a tag set with the classic ID after the upgrade stays on the classic project and never reaches the upgraded one. Replace the saved ID with the upgraded project's ID and set the tag again.